**Questions about what Claude carries between conversations in unified Claude**

These answers apply to the unified Claude experience, where chat and Claude Cowork share a single conversation.

**Does Claude use what it remembers from my chats when it works on a task?**
Yes. Claude uses memory from your chats in the tasks it works on for you.

**What about memory from Cowork tasks that ran on my computer?**
If a Cowork task ran only on your computer, its memory stays with that task.

**Can I use a project outside a Cowork task?**
Yes. Projects work in every conversation.

**My project is moving from my computer to my Claude account. Does its memory come along?**
A copy of the project's memory goes to your account too, on the condition that memory is on. This differs from Cowork tasks that ran only on your computer, whose memory remains with those tasks.

**I want the same tone in every reply. Where do I set that?**
Put it in **Instructions for Claude**, under **Settings > Your Claude**. That setting is for preferences that should apply to every conversation, and tone is such a preference.

**And my steps for formatting the weekly report?**
Write those as a skill, which is a description of how you like a task done that Claude follows when the task comes up. The test is scope. Steps for one kind of task go in a skill, and preferences for all conversations go in **Instructions for Claude**.